**When message content is missing in Anthropic's Compliance review API**

A message's content is not always returned by Anthropic's beta Compliance review API, and the API has a type for saying why. Two reasons are defined, each as its own variant:

- `BetaComplianceReviewContentNotCaptured`
- `BetaComplianceReviewStoredCopyUnavailable`

Anyone looking up the cause of absent content will find one of this pair. Both are members of the union type called `BetaComplianceReviewContentUnavailableReason`.